**I log every catalog search Claude makes by reading `input.pattern`. After swapping search variants on the Claude API, that field is gone. What changed?**

You most likely moved from the regex variant of tool search to the BM25 variant, and BM25 puts its search in a different field. The two variants, both available on Claude 4.5 and later models, differ in three ways:

| Variant | Search style | Input field | Maximum length |
|---|---|---|---|
| `tool_search_tool_regex_20251119` | Python `re.search()` pattern | `pattern` | 200 characters |
| `tool_search_tool_bm25_20251119` | Natural language query | `query` | 500 characters |

The search sits in the `input` of the `server_tool_use` block, which records Claude's call to the search tool. Update the logger to read `query` when BM25 is in use and `pattern` when regex is.